**Filling in a config file for a chemistry assistant**

A university lab's developer is setting up a reaction-planning assistant and wants to begin with the strongest models, trimming cost later. The config file needs exact identifiers, and guessing them from marketing names seems risky.

This is the capability-first approach: start with a highly capable model, then optimize for efficiency. Three Claude models suit it:

| Model | Model ID | Access |
| --- | --- | --- |
| Claude Opus 5.6 | `claude-opus-5-6` | The approach's starting point |
| Claude Fable 5.2 | `claude-fable-5-2` | Open to all customers |
| Claude Mythos 5.2 | `claude-mythos-5-2` | Only organizations verified through Anthropic's verification programs |

Adaptive thinking is always on in all three models. Because the lab has not gone through verification, the developer lists only `claude-opus-5-6` and `claude-fable-5-2`, with Opus 5.6 as the default.